SEP-1046, created on 2025-07-23 for the Model Context Protocol (MCP), encouraged RFC 7523 JWT Assertions in the OAuth client credentials flow but left two details unspecified. It did not say how to populate the contents of the JWT, and it did not say how to discover the client's JWKS URI, which is needed to validate the JWT. Both were left open pending the maturity of other RFCs that can define these profiles. SEP-1046 is Final, and the current MCP specification is the authority on requirements.